The design patent output of the infringement-triage skill (ip-legal plugin, Anthropic's claude-for-legal repository) has Claude walk through the features and flag which look functional, and so unprotected, and which look ornamental. It also raises the 35 U.S.C. §289 damages flag, concerning the infringer's total profits on the "article of manufacture," and the trade dress cross-flag under Lanham Act §43(a). Anything beyond first-pass triage is routed to a design patent specialist, because design patent litigation is a subspecialty. In the skill's words: "This skill flags issues; it does not assess infringement."